Asking to join a Zoom Video SDK session is not the cue for an iOS app to start local media. The cue is the join success callback, the notification that the app has actually joined the session, and local media should start only once it fires. That timing rule comes from the iOS Lifecycle Workflow page of the Zoom plugin, a partner-built Claude plugin in Anthropic's knowledge-work-plugins repository, whose flowchart likewise puts "Start/stop local media" right after "Join session."